`expires_at` on a Claude Files API file object reports when that file expires. With `client.files` and no beta header (TypeScript SDK 0.119.0 or later), a file that has no expiry shows `null` in this field. Requests that send the old `files-api-2025-04-14` beta header behave differently: they get `expires_at` back only when an expiry is set.

```typescript
const temporary = await client.files.upload({
  file: await toFile(fs.createReadStream("report.pdf"), undefined, {
    type: "application/pdf",
  }),
  expires_in_seconds: 86400,
});
console.log(`Expires at: ${temporary.expires_at}`);
```